# How to look up what an RBAC Role grants in the Claude API

The Claude API has an organization endpoint that answers one question: which permissions does a particular RBAC Role grant? RBAC stands for role-based access control. The operation is named List RBAC Role Permissions, and a call to it is assembled in three steps.

**Step 1: Choose the role.** The endpoint reports on a role that the caller names, so the starting point is that role's identifier. It is supplied as `rbac_role_id`.

**Step 2: Build the path.** The identifier is a path parameter, meaning that it is written into the URL path itself. It replaces the braced placeholder between `rbac_roles` and `permissions`:

```
/v1/organizations/rbac_roles/{rbac_role_id}/permissions
```

**Step 3: Send the request with GET.** The full method and path are:

```
GET /v1/organizations/rbac_roles/{rbac_role_id}/permissions
```

The call lists the permissions granted by the role whose ID appears in the path. Checking a second role means repeating the request with that role's ID in the same position.

**The object name to know.** In the Claude API's organization RBAC roles reference, an RBAC Role Permission is represented by the `RBACRolePermission` object. That name and the endpoint are both documented on the Permissions page at https://platform.claude.com/docs/en/api/organization/rbac_roles/permissions.